Editors in a newsroom drafting tool can change models from a dropdown halfway through a story that began on Claude Fable 5.1. The developer never rewrites history, yet some sessions lose their earlier reasoning and show `model_binding_mismatch`.

That marker means the conversation was routed to a model that cannot read its earlier thinking blocks. Under preserved thinking on the Claude API, a `thinking` block's `signature` records both the conversation and the model that produced it. A separate model check, distinct from the check on conversation history, decides whether the current model can read the block at all.

A preserved-thinking migration report keeps these cases out of the table of history edits. They go in their own section, "Reasoning lost by routing", which lists the conversations concerned, the turns affected and the routing decision recommended for the dropdown.